**Which Zoom plugin skill covers which part of an in-meeting app**

Building an app for the Zoom meeting interface breaks into three jobs, and the Zoom plugin for Claude assigns a skill to each. Authenticating falls to the `oauth` skill. Making API calls from a server, which is the optional part, falls to `zoom-rest-api`. The main work rests on `zoom-apps-sdk`, labelled the primary skill. This three-skill list comes from the plugin's In-Meeting Apps guide in Anthropic's `knowledge-work-plugins` GitHub repository.